Trained-in schemas are the reason to pick an Anthropic-schema tool on the Claude API over a custom equivalent. Claude has been optimized on thousands of successful trajectories that use the exact signatures of `memory`, `bash`, `text_editor`, `computer` and `browser`. As a result, it calls these tools more reliably and recovers from errors more gracefully than it would with a custom tool that does the same thing.